**`isPlaced` and `reason` from `$.ui.open` (Claude Code mods)**

`isPlaced` is the field in the result of `$.ui.open` that tells a Claude Code mod whether its pane appeared. The call resolves to `{ isPlaced: true }` when it did. When the pane is waiting for a wider terminal, `isPlaced` is `false` and `reason` is a string that says why. A waiting pane appears when the user opens it or widens the terminal. `$.ui.toast('Your message')` shows a toast notification, which announces something without opening a pane.

```javascript
const result = await $.ui.open({ id: 'hello-tabs' })
if (!result.isPlaced) $.ui.toast('Run /hello-tabs to see the pane')
```